Knowing when a downloaded chat file can be used in a Zoom Video SDK for Web app depends on two payload fields: `status` must be `'success'` and `fileBlob` must exist. The same payload carries `fileName` and `progress` for showing the download's advance. All four fields reach the app through a listener on the main client for `chat-file-download-progress`.

```javascript
client.on('chat-file-download-progress', (payload) => {
  if (payload.status === 'success' && payload.fileBlob) {
    // File ready
  }
});
```